"What should I know about food trucks?" is the whole of Marco's prompt, and the AI's answer could have been written for anyone. He owns a taqueria and is weighing a mobile second location. According to Claude Academy's AI Fluency for Small Businesses course, effective Description, the skill of communicating a need so the model can act on it, provides context. Three pieces belong in a research prompt: what the business does, what the owner is trying to accomplish, and what the owner specifically needs to know. Marco's revision might say that he runs a sit-down taqueria, that he wants to decide whether to add a truck, and that he needs to understand the licensing steps and likely costs involved.